The head of operations at a retailer has watched her data team spend months building an AI agent for business questions. When she asks how often it is right, nobody can say.

Anthropic's data team calls this a common pattern and suggests offline evals as one way to address it. An offline eval is a simple question/answer pair. The team compares them to offline testing for an ML model and is clear about the limit: they don't tell you the performance of your online agents, the ones serving real users. What they do give is a good sense of whether there are critical gaps. Her team could therefore assemble questions with known answers, run the agent against them, and read the result as a check for gaps rather than a measure of live accuracy.